The `api_keys` array returned by `GET /v1/compliance/organizations/{org_uuid}/settings` (effective organization settings, Anthropic's Compliance API) works as an inventory of Compliance Access Keys. It holds every key configured for the parent organization, so the linked organization you query makes no difference to its contents. One exception exists: a key for one organization lists only that organization's keys. Deactivated keys stay in the array with `is_active: false`, and so do keys carrying only the retired `read:compliance_org_settings` scope, which supports audit and cleanup.